The trend analysis process in the performance-report skill of Anthropic's marketing plugin runs in seven steps:

1. Chart the metric over time, with at least 8-12 data points for meaningful trends.
2. Identify the overall direction: upward, downward, flat or cyclical.
3. Calculate the rate of change, noting whether it is accelerating or decelerating.
4. Overlay key events such as campaigns launched, product changes and market events.
5. Compare to benchmarks or targets.
6. Identify correlations with other metrics.
7. Form hypotheses about causation and plan tests to validate them.